**Can I take photos at Code with Claude, and might I end up in Anthropic's footage?**

Yes to both, with conditions. The Code with Claude Code of Conduct lets attendees photograph the conference for personal, non-commercial use only, while photography or recording for commercial purposes requires prior written consent from Anthropic. Certain sessions will be clearly marked as confidential or no-recording, and attendees must comply with those designations. By attending, you consent to being photographed, filmed or recorded by Anthropic or its designated representatives for marketing, promotional and educational purposes, as set out in the Conference Terms & Conditions.